**My project was private in the old Claude Security, so I assume only people with GitHub access to the repo can see its findings now. Right?**

Not quite. After the move to the new Claude Security experience, members who have the "View all projects" permission can see moved projects that were private before, along with their findings. That holds even for repositories those members can't access on GitHub, so GitHub permissions don't limit what they see here. Admins decide, through role-based access control, who can view all projects, so ask yours who has it. Claude Security is in beta on Claude Enterprise plans.